**Q: SEP-2495 vs SEP-3415: competing proposals?**

They are complementary Model Context Protocol (MCP) proposals that cover different steps. SEP-3415, the Events Extension (created 2026-10-05, status Final), defines how a client subscribes to things that happen in an upstream system and receives them by poll, push or webhook. It leaves the next step, delivering the event to the model, to the client as an application-layer matter.

SEP-2495, titled Event-Driven Tool Invocation, addresses exactly that next step: how an event pushed by a server re-enters the LLM. Read SEP-3415 for subscription and delivery, and SEP-2495 for the hand-off from a delivered event to the model.